**Total beginner question. I keep seeing "user profile" around Linked billing. Is that the customer's login at Anthropic?**

It isn't their login. In Linked billing, a beta feature of Claude Platform OAuth that lets customers pay for Claude usage in your product, a user profile is a record that you create in your own Claude organization to stand for one customer. If Acme uses your product, you make a user profile for Acme.

When Acme links its Claude organization to your OAuth app, that step creates a connection, which ties Acme's organization to Acme's user profile. Your Claude API requests for Acme then name that profile in the `anthropic-user-profile-id` header.